Side letters and amendments depend on context, and bulk-review tools miss how they interact with the main agreement. For that reason they stay out of batches sent to tools like Luminance or Kira, as do bespoke or heavily negotiated documents. Work that asks "what does this mean for the deal" rather than "does this clause exist" is kept back as well. These exclusions, and the reasoning about side letters, come from the `ai-tool-handoff` skill in the corporate-legal plugin of Anthropic's `claude-for-legal` repository.